The invoice-chase skill belongs to Anthropic's Small Business plugin, published in the anthropics/knowledge-work-plugins GitHub repository. It can draw accounts-receivable (AR) data, the record of what customers owe, from MYOB, NetSuite, QuickBooks, Xero, Zoho Books, PayPal, Stripe and Airwallex. Ledgers are treated as peers, so whichever one the owner has connected becomes the AR source. When two ledgers are connected, the skill's instruction to Claude is to ask which of them holds the invoices and to name it.